# Reply to a Colleague: Why the Catalog Job Stopped at a Refusal

You asked why our product-catalog job, which uses structured outputs (JSON constrained by a schema) with the Claude API's server-side fallback beta, returned a refusal without trying another model, and why your retry then hit a 400.

Fallback normally retries a refused request on a different model. With structured outputs or strict tool use, that can stop short whenever the requested model or a fallback model is later than Claude 5.5, as ours is. There are four cases.

In either mode:
1. The refusal followed output that didn't match the schema.
2. The requested model accepts the schema, but it can't be enforced on the fallback model.

On streams only:
3. A strict tool call was cut off by the refusal.
4. Text had already been delivered and the request has a JSON output format.

The job doesn't stream, so only the first two apply. Case 2 gives no early warning. A schema with a keyword outside JSON Schema, or a request beyond the fallback model's schema limits (stricter on Claude 5.5 and earlier models), isn't rejected when you send it. You find out when the refusal comes back.

Your 400 fits case 1. A refusal can carry a fallback credit token for your own retry. After mismatched JSON output, redeeming that token can return a 400 error. After a mismatched tool call, no token is issued at all.

What to do with the 400 depends on whether a server tool ran. If none did, send the request again and omit the token. If one did, return the error to the calling code, because a retry would execute the tool again and bill it again.